**People versus structure: picking a scope**

Some directory calls in the Claude Compliance API describe structure: which roles an organization defines and which groups exist. Others describe people: who is in a group, and what instructions members saved for Claude through the beta, Enterprise-only user preferences endpoint. Structure calls, whether they list or fetch by ID, run under `read:compliance_org_data`. Calls about people run under `read:compliance_user_data`, and asking for preferences without it produces 403 Forbidden. To enumerate groups and then their members, create the Compliance Access Key with the two scopes together.